The privco-mcp-search skill, part of the PrivCo Data plugin in the Claude marketplace, covers what its description calls the "non-obvious filter semantics" of the PrivCo MCP (Model Context Protocol) tools. Filter semantics here means what the tools' filters signify and what values they expect. Among the points the skill addresses are using the full state name, telling industry apart from keyword, and the sorting enum, an enum being a fixed set of allowed values.